Priya maintains a search tool on an MCP server. Before each release she opens several terminals, fires calls by hand and guesses whether the server feels slow. The MCP Inspector CLI replaces that habit with its `--load` flag, which calls one tool, or a weighted mix of tools, resources and prompts, repeatedly and concurrently. A load run prints a latency and error-rate summary in place of the usual result.

To keep 20 calls in flight for 30 seconds and fail the job if p99 (99th-percentile) latency is above 250 ms, she runs:

```bash
mcp-inspector --cli <server> --method tools/call --tool-name search \
  --tool-arg query=mcp --load --load-concurrency 20 --load-duration 30 --load-max-p99 250
```

Here `<server>` stands for her stdio command, her URL with `--transport`, or a `--config`/`--server` pair. Without a global install of the `mcp-inspector` binary, she invokes it through `npx @modelcontextprotocol/inspector` instead.